A morning news digest grew one feature at a time. Its headline writer, its summarizer and its topic tagger are three Java classes, and each constructor builds its own connection to Claude with `AnthropicOkHttpClient.fromEnv()`. A reviewer asks whether that repetition costs anything.

It does. Every Anthropic Java SDK client carries a connection pool and thread pools, and those are more efficient when requests share them. An application should therefore create no more than one client and pass it around:

```java
AnthropicClient client = AnthropicOkHttpClient.fromEnv();

HeadlineWriter headlines = new HeadlineWriter(client);
Summarizer summaries = new Summarizer(client);
TopicTagger tagger = new TopicTagger(client);
```

The three classes are the digest's own code. If one of them temporarily needs different settings, such as another retry count, it can call `withOptions()` on the shared client, which reuses the same pools and leaves the original client unaffected.